Lower cost, managed context and higher intelligence are the three goals that Anthropic attaches to one of its Code with Claude sessions. The listing on claude.com promises to show attendees how to apply what it calls "our latest platform capabilities" and offers a recording for anyone who wants to watch it. That session is titled "Getting more out of the Claude Platform".